**A skill for checking a local web app in a browser**

Checking that a frontend works, tracking down odd UI behavior, taking screenshots of the browser and reading browser logs are the jobs Anthropic groups into a single Claude skill. The applications in question run locally, and Playwright is the tool that drives the interaction and testing. In the anthropics/skills repository on GitHub, the skill that covers this work is named `webapp-testing`, and its instructions are in the file `skills/webapp-testing/SKILL.md`.